**Five `true` values and seven `false` values**

For a maximally restricted deployment of Claude Desktop on third-party (3P), an administrator can set seven keys to `false`: `modelCatalogEnabled`, `isLocalDevMcpEnabled`, `isDesktopExtensionEnabled`, `skillCreationEnabled`, `userPluginMarketplacesEnabled`, `userPluginUploadsEnabled` and `scheduledTasksEnabled`. Another five take `true`: `disableDeploymentModeChooser`, `disableEssentialTelemetry`, `disableNonessentialTelemetry`, `disableNonessentialServices` and `disableAutoUpdates`. The value of `deploymentMode` is `3p`. These settings are part of the example key set known as the Locked down security profile.